Before his team connects anything new to Claude, an engineering lead at a design agency keeps an inventory of what each add-on contains. A colleague has asked to use the one for their web host, Netlify, so he needs the exact names of the tools that come with it.

The Netlify plugin, listed in the Claude marketplace at claude.com/marketplace/plugins/netlify, provides six tools:

- `netlify-coding-rules`
- `netlify-user-services`
- `netlify-deploy-services`
- `netlify-team-services`
- `netlify-project-services`
- `netlify-extension-services`

Every name begins with the `netlify-` prefix. Five of them end in `-services`, with user, deploy, team, project or extension in the middle, while `netlify-coding-rules` is the one that does not follow that pattern. He records all six in his inventory beside the plugin's stated purpose, which is to create, deploy, manage and secure websites on Netlify.